Tools that Claude needs are sometimes hosted on a remote MCP server rather than inside the application. The Messages API can reach them directly: the developer names the server and its URL in the request, and Anthropic establishes the MCP connection on the server side. The feature that does this is the MCP connector. It is a beta, enabled with the flag `mcp-client-2025-11-20` and called through the beta namespace, which in the Python SDK is `client.beta.messages.create(...)`.